Pasting an OAuth token into the spot where an API key used to sit leaves a raw Claude API script incorrectly converted. The two credentials travel in different HTTP headers, so a curl or httpx script needs its header changed along with the value. Drop the `x-api-key:` line, which is for API keys, and send the token as `Authorization: Bearer` followed by the token.